**Q: I've always treated the grader as ground truth. If it fails an answer from our Claude app, shouldn't I rewrite content until it passes?**

A: Only if the grader is right. An eval hill-climb (`/claude-api hillclimb`) has a root-cause bucket called grader disagreement, and two signs put a failure there. One is an output that looks correct to you but is marked wrong. The other is a prompt and a grading rubric that ask for different things. In both cases the thing to repair is the grader, and another content round on the artifact won't move those failures. After the repair, re-grade every variant in place from its stored outputs, and compare old and new grades before you overwrite anything.